**I need to convince my manager that scoring our Claude prompts with automated tests is useful. What do we actually get out of it?**

Running prompts through an evaluation pipeline, which scores them with objective metrics over a broad range of test cases, gives your team four benefits:

- You identify weaknesses before they become production issues.
- You compare different prompt versions objectively.
- You iterate with confidence, based on measurable improvements.
- You build more reliable AI applications.

If two engineers disagree about which version of a prompt is better, for instance, the scores give them an objective basis for deciding. Be upfront with your manager that this data-driven, evaluation-first approach requires more initial investment in time and testing infrastructure.